**Narrowing web access for every agent in one existing session**

Several agents in one Claude Managed Agents (beta) multiagent session may be able to reach sites you now want off limits. One change covers them all: update the session's tools while it is `idle`, and put new lists on the web tools of the agent the session runs. Each remaining agent follows the lists from its next turn. The same update cannot turn off another agent's tool or alter its permission policy. For that, update each agent and start a new session. The settings that spread are `allowed_domains` and `blocked_domains`.